Tomasz is a medical writer assembling his first phase 3 protocol. He has several paragraphs about people stopping treatment or leaving the trial, and he is about to paste them straight under a chapter heading. In the NIH/FDA clinical trial protocol template in Anthropic's anthropics/healthcare GitHub repository, that chapter is Section 7, "Study Intervention Discontinuation and Participant Discontinuation/Withdrawal". The study intervention is the drug, biologic or device under test. The template says no text is to be entered directly under this heading; content goes under the relevant subheadings. Tomasz therefore splits his draft. Material on halting or pausing treatment goes in 7.1 Discontinuation of Study Intervention, and material on people leaving the trial goes in 7.2 Participant Discontinuation/Withdrawal from the Study. The Section 7 heading itself stays without body text.